**Q: Engagement stats versus audit records for Claude Enterprise: same API or different?**

A: Different. Engagement and adoption data comes from the Claude Enterprise Analytics API, which reports user activity, active-user summaries, and project, skill, and connector usage across Claude products such as chat, projects, and Claude Code. Its credential is an Analytics API key, which the primary owner creates on the API settings page in claude.ai (**API** under **Organization settings**).

For audit or compliance data, set up the Compliance API instead. That data uses its own key types, so access is arranged separately from analytics. An organization that wants both kinds of data provisions each one: the Analytics API key for engagement and adoption, and Compliance API access for audit and compliance.